A company's own gateway or bootstrap endpoint can authenticate Claude Office add-in users with Entra tokens, using the manifest settings `entra_scope` and `gateway_auth_source=entra`. That needs a scope the add-in can request. Per the claude-for-msft-365-install plugin, the scope (`access_as_user` is one example, with admin consent enabled) is created on the app's Expose an API page, after the Application ID URI has been set in the form `api://<app-guid>`. It then gets added as a delegated permission through API permissions → My APIs, which in a one-app setup means the app points at itself.